`create_validation_image.py` is a script in the PDF skill of the research-agent demo (anthropics/claude-agent-sdk-demos repository). It is run once for each page of a non-fillable PDF form, from the directory that contains the skill's FORMS.md, and it takes a page number, the path to `fields.json` (the file of field descriptions and bounding boxes), an input image path and an output image path. The resulting validation image has red rectangles where text should be entered and blue rectangles covering label text.

```
python scripts/create_validation_image.py <page_number> <path_to_fields.json> <input_image_path> <output_image_path>
```